# Table design: keeping Security posture responses in SQL

The Compliance API's Security posture endpoint (`GET /v1/compliance/organizations/{organization_id}/security_posture`) returns a list of controls for one organization. These two tables hold what a reporting query needs.

```sql
CREATE TABLE posture_run (
  run_id INTEGER PRIMARY KEY,
  organization_id TEXT, evaluated_at TEXT, comments_status TEXT
);
CREATE TABLE posture_control (
  run_id INTEGER, id TEXT, section TEXT,
  status TEXT, rating TEXT, attested_by_user_id TEXT
);

SELECT section,
  SUM(CASE WHEN rating = 'passed' THEN 1 ELSE 0 END) AS passed,
  SUM(CASE WHEN rating IN ('passed', 'failed', 'not_attested')
            AND status <> 'attestation_not_enabled'
      THEN 1 ELSE 0 END) AS total
FROM posture_control WHERE run_id = 1 GROUP BY section;
```

**No score column.** The response carries neither a score nor counts, overall or per group, so the query computes them. It follows the rule of the Security posture page's summary line: `descriptive` entries fall in neither number, and `attestation_not_enabled` entries are dropped from the total.

**One grouping column.** `section` is all that the response offers for grouping. The query is valid, but its rows are not the page's rows. The page groups by product, using more than sections, and those groups cannot be rebuilt from this data.

**An ID only for the person.** `attested_by` identifies who attested by `user_id` alone, with no name or email address. The value equals the `actor`'s `user_id` on the attestation activity, which makes it a join key. List organization users supplies names and email addresses for current members.

**No constraint on `comments_status`.** This field explains how to read a `null` `comment`. The schema defines `not_permitted`, `requires_organization_key`, `available`, `not_enabled` and `unavailable`, but more can be added, and a fixed list would reject the row. Store the raw text and interpret an unknown value as `unavailable`.